Mid-afternoon, the developer of a garden-center chain's inventory tool notices duplicate plant names while the agent is still merging supplier lists. He wants the agent's plan before fixing the prompt and wonders whether to hold on.

The plan is a dynamic workflow in Claude Managed Agents (beta), and it can be requested only after the workflow run has ended. A Python SDK client tracks open runs like this:

```python
for event in stream:
    match event.type:
        case "workflow_run.created":
            open_runs.add(event.workflow_run_id)
        case "workflow_run.status_ended":
            open_runs.discard(event.workflow_run_id)
```

Normally he waits for the run to end and the work to finish, then asks in a paid turn. Waiting is not worthwhile if the run is paused, its state is unclear, or it could run for hours. In those cases he makes the fix now and treats it as an inference from the run's events and threads. A `user.interrupt` offers no shortcut, because no event that a client sends ends a run.